**Q: I keep seeing WisdomAI in the Claude marketplace. What is it actually for?**

WisdomAI is a plugin listed in the Claude marketplace under the tagline "Trustworthy answers from your governed enterprise data." Its listing calls it "the enterprise data harness inside Claude." The listing uses "harness" for the layer that applies data access and business definitions at runtime, when a question is asked. The intended use is complex analytical questions where, in the listing's words, "the answer has to be deterministic, traceable, and consistent." One example prompt the listing gives is "How did Q3 net revenue track against plan in EMEA?" These descriptions are the listing's own claims about the WisdomAI product.